**Which SDK version is the Zoom plugin's Windows Meeting SDK skill written against?**

The documentation in the `zoom-meeting-sdk-windows` skill is based on Zoom Windows Meeting SDK v6.7.2.26830. This skill is part of the partner-built Zoom plugin for Claude in the GitHub repository anthropics/knowledge-work-plugins, and it covers the native C++ SDK for embedding Zoom meetings in Windows desktop applications and headless bots. For Zoom's own material, the skill points to the official docs at https://developers.zoom.us/docs/meeting-sdk/windows/, the API reference at https://marketplacefront.zoom.us/sdk/meeting/windows/annotated.html, and the SDK download at https://marketplace.zoom.us/.